**I'm writing a skill and its output comes out different every time. Does Anthropic's financial-services repo have any guidance on that?**

Yes. In Anthropic's GitHub repository anthropics/financial-services, the financial-analysis vertical plugin includes a skill-creator skill with a reference file named output-patterns.md. That file is meant for skills that need to produce consistent, high-quality output, and it describes two patterns. The first is the Template Pattern, in which the skill provides a template for the output format and sets how strict that template is. The second is the Examples Pattern, in which the skill provides input/output pairs showing what good results look like. The file includes sample text for each: two report templates for the first pattern and a commit-message instruction for the second.